Yesterday the Owner of a small accounting practice on a Claude Team plan posted the firm's new ledger helper in the organization's settings. Today a bookkeeper opens Claude Desktop, finds nothing new installed, and reports that the rollout failed.

Nothing failed. The helper is a desktop extension, a local MCP server packaged as an `.mcpb` file. On Team and Enterprise plans, uploading one makes Claude add it to the organization's connectors, and members then install it themselves. The bookkeeper needs to find it in the directory in Claude Desktop and install it, and if the allowlist is on, the Owner must first add it there. Two more points apply to every upload: the extension is only for the organization that uploaded it, and the `name` in its `manifest.json` needs to be unique.